**Q: A teammate told me SEP-985 got rid of the WWW-Authenticate header for MCP metadata discovery. Should I rip that parsing code out of our client?**

Leave it in, because your teammate is mistaken. SEP-985, the Model Context Protocol (MCP) proposal created on 2025-07-16, retained support for the WWW-Authenticate header, which the MCP spec already included. In the accepted design, a client that receives a 401 Unauthorized response checks this header first. If it carries a `resource_metadata` parameter, the client uses that URL to fetch the protected resource metadata, which gives the authorization server's URL. The proposed wording says clients MUST interpret the header and servers SHOULD return it.

What SEP-985 added was a fallback for when the header is missing. The proposal is Final and kept as a historical record, so confirm today's requirements in the current MCP specification.